**Context, output and thinking in Claude Mythos 5**

Three properties shape a request to Claude Mythos 5: how much text it can take in, how much it can return, and how it decides to reason.

The context window holds 1M tokens. Translating that into words depends on the tokenizer, the component that splits text into tokens. The current Claude tokenizer arrived with Claude Opus 4.7, and on it 1M tokens comes to roughly 555k words, or about 2.5M Unicode characters. Models earlier than Claude Opus 4.7 fit about 750k words in the same million tokens, so a word-based estimate carried over from those models overstates what fits. Claude Mythos 5 reads both text and images, and it answers in text.

Output is capped at 128K tokens, which is the limit for the synchronous Messages API. A higher ceiling of 300k output tokens exists in beta on the Message Batches API, enabled by the `output-300k-2026-03-24` header. It covers Claude Opus 5.5, Claude Opus 5, Claude Sonnet 5.5, Claude Sonnet 5, Claude Haiku 5.5, Claude Opus 4.8, Claude Opus 4.7, Claude Opus 4.6 and Claude Sonnet 4.6. Claude Mythos 5 does not appear in that group.

Reasoning on Claude Mythos 5 uses adaptive thinking, and it is always on. In this mode the model itself decides how much to think, and the effort parameter steers that decision. Effort defaults to `high` for Claude Mythos 5 on the Claude API. Adaptive thinking is distinct from extended thinking, the manual mode on earlier models that is controlled with `budget_tokens`.